**Dry-run create in the `cma-dispatcher` preflight**

The dry-run create is a preflight check specific to the direct path of `cma-dispatcher`, where the dispatcher creates each CMA session's Kubernetes Sandbox itself rather than through a SandboxClaim. It submits the Sandbox the dispatcher would create from the template, including the reference to the nonce Secret that the fetch container reads. Two conditions apply: the dry run must pass, and the schema the cluster serves must drop no field.